`external_key_validation_failed` is an HTTP 400 error code from Create Workspace (`POST /v1/organizations/workspaces`) in the Claude API. It concerns the External Key, the customer-managed encryption key (CMEK) configuration that a request names in `external_key_id`. The code means the key failed Anthropic's validation, and the request was refused as a result. If there is a reason to report, the error's message gives it.